`Inject`, called on `propagation.TraceContext{}` in OpenTelemetry for Go, copies the active span's trace context (the data that ties a request to a trace) into a carrier. With `propagation.HeaderCarrier(req.Header)` as the carrier, that context lands in the headers of an outgoing request:

```go
propagation.TraceContext{}.Inject(ctx, propagation.HeaderCarrier(req.Header))
```

The call is for Go programs that talk to the Claude API without the Anthropic SDK, whether over raw HTTP or through some other client. It links the Claude API's spans to the program's own trace.